**Q: I wrote a prompt for Claude that reads well and gives nice answers. Is there anything else I need to learn before I build a real app on it?**

A well-written prompt is only the starting point. Building reliable AI applications with Claude depends on two separate concepts. The first is prompt engineering, which gives you techniques for crafting better prompts. The second is prompt evaluation, which measures how well those prompts actually work. They answer different questions: engineering deals with how to write and improve the prompt, and evaluation tells you whether the result is effective. You have made a start on the first one. Before you rely on the prompt in an application, learn the second so that you have measurements to go on.